**Q: We run Claude Code through Amazon Bedrock with telemetry off. A plugin's log monitor works for a friend elsewhere but not for us. Is it a version thing?**

It may well be. Plugin monitors, the background shell commands whose output reaches Claude as notifications, require Claude Code v2.1.310 or later in several setups: on Amazon Bedrock, Claude Platform on AWS, Google Cloud's Agent Platform, or Microsoft Foundry, or when `DISABLE_TELEMETRY` or `CLAUDE_CODE_DISABLE_NONESSENTIAL_TRAFFIC` is set. The requirement applies when feature-flag fetching is off. Bedrock is on that list, and so is `DISABLE_TELEMETRY` if that's how you turned telemetry off. Check your Claude Code version and update to v2.1.310 or newer if you're behind.